**Q: I asked Claude Code to read some pages out of a long PDF and it failed with `pdftoppm is not installed`. I've never heard of pdftoppm. What do I install?**

Install poppler-utils. When a page-range PDF read in Claude Code's Read tool fails with that message, the fix depends on your platform.

On macOS:

```
brew install poppler
```

On Debian and Ubuntu:

```
apt-get install poppler-utils
```

On Windows and other platforms, install a poppler build that puts `pdftoppm` on your `PATH`.

A page-range read is one where Claude passes a `pages` value such as `"1-5"`, which is how it reads PDFs longer than 10 pages. That's why a long document is where the error shows up.